**When do GitHub copies disappear from a Cowork project?**

*If I go offline or disconnect GitHub, do the repo files in my Cowork project vanish?*

It depends on the cause. This applies where your organization deploys Claude Desktop with its own model provider and has set up the GitHub connector.

The copies are removed if you disconnect GitHub, if your organization turns it off, or if your GitHub account can no longer open the repository. Removal happens the next time you open the project's page or Claude starts work in the project. The files return once Claude can open the repository with your account again.

Going offline is different. When Claude Desktop simply can't reach GitHub, or its sign-in there has ended, the copies stay where they are.